Security controls in a Claude Enterprise organization can drift from a secure baseline, whether the control is connector auto-approval, data retention, network egress, permission bypass, trusted devices, or enforcement of single sign-on (SSO). An integration that compares these settings to the baseline continuously and raises an incident with remediation steps on drift is Bluebear Security, built on the Claude Compliance API. The same integration links activity in Claude with what AI coding agents ran on developers' machines.